Preparing for a board meeting, the finance lead of a software company needs to look beyond everyday accounts. He wants to know whether Claude can also see the company's treasury and investment side at Mercury.

The tool list of the Mercury plugin in the Claude marketplace shows that both areas are included. For treasury, the plugin offers `getTreasury` and `getTreasuryTransactions`. For investments, it offers `getInvest` and `getInvestActivity`. These four sit alongside the plugin's tools for accounts, cards, invoices and payments, all reached by connecting a Mercury account to Claude.

Any figures that he takes into the boardroom need his own review first. The Mercury listing states that AI-generated responses and suggested actions may vary and are not guaranteed.